Appearing on an Anthropic list carries no endorsement. A developer browsing for outside tools to attach to Claude may see named servers and assume that Anthropic runs or vouches for them, but ownership and operation lie with third parties who designed their services to work with the Claude API. This is the status of the remote MCP server examples shown for Claude Platform, which developers reach through the MCP connector API.